**`credentials().create` and `credentials().update` compared: ID placement**

`credentials().create` and `credentials().update` both act on credentials in a Claude Managed Agents vault (a beta store for MCP server credentials), but the Anthropic Java SDK gives them different leading arguments. `create` starts with the vault ID. `update` starts with the credential ID, and the vault ID moves into the request through `.vaultId(...)` on `CredentialUpdateParams`.

```java
var credential = client.beta().vaults().credentials().create(vault.id(), createParams);

client.beta().vaults().credentials().update(credential.id(),
    CredentialUpdateParams.builder()
        .vaultId(vault.id())
        .auth(updateAuth)
        .build());
```

Here `createParams` is a `CredentialCreateParams` and `updateAuth` is a `BetaManagedAgentsMcpOAuthUpdateParams`.